**Hand-written shell and file schemas for a static site fixer**

A museum's website is built from Markdown files, and its maintainer wants `claude-opus-5-6` to repair broken links and then rerun the build. He has begun drafting two JSON Schemas of his own, one for "run this command" and one for "change this file", and keeps second-guessing the parameter names.

The Claude API already has Anthropic-schema client tools for this, including the bash tool and the text editor tool. They are client tools whose schema comes from Anthropic, so he does not have to design one. Like other client tools, they go in the top-level `tools` parameter of the API request. Each is declared by a date-versioned `type`, a type value that carries a date. The accepted fields are specific to each tool, so he checks the bash tool's page and the text editor tool's page, both linked from the Tool reference, before filling in either entry.